**What if the dispatcher has no branch for the requested tool name?**

A hand-written Claude API loop in Python needs no special case for this. The loop already catches exceptions from tool execution and reports them:

```python
except Exception as exc:
    tool_results.append({"type": "tool_result", "tool_use_id": block.id,
                         "content": str(exc), "is_error": True})
```

An unrecognized name only has to raise, and it then follows the same route as an oversized attendee list. In the error-handling version of an example calendar agent, the `run_tool` function does so on its last line with `raise ValueError(f"Unknown tool: {name}")`.